**Interrupting Claude partway through a Slack task**

If you realize that you gave Claude Tag the wrong task, whether you have a button to halt it depends on where the conversation is. In a DM you see only an "is thinking…" line, with no button to interrupt the work. In a channel thread, find the working indicator at the bottom of the thread and select **Stop**.